In the Claude Messages API, a mid-conversation system message is sent by appending a message whose `role` is `"system"` to the `messages` array. Its position marks the point where the instruction starts to apply. The feature is available on select models, including Claude Opus 5.6 and Claude Sonnet 5.5. In this array, the instruction takes effect after the second user turn:

```json
[
  {"role": "user", "content": "Explain recursion."},
  {"role": "assistant", "content": "Recursion is when a function calls itself."},
  {"role": "user", "content": "Show an example."},
  {"role": "system", "content": "Write code examples in Python from now on."}
]
```